**Requiring a tool call while thinking is on**

A developer who wants both thinking and a required tool call in one Claude API request gets an error if the request uses a `budget_tokens` budget, that is, extended thinking. Migrating to adaptive thinking changes the picture without guaranteeing success: the outcome there varies from model to model, so the target model is the thing to check. The feature in question is called forced tool use.